**`otelHeadersHelper` failure warning in Claude Code**

`otelHeadersHelper` became the subject of a startup warning in Claude Code 2.1.275. If a helper is configured and it fails, Claude Code shows the warning when it starts. According to the changelog, the purpose is to make sure that sessions which silently export no telemetry are noticed.